**`custom_tool_use_id` versus `tool_use_id` in Claude Managed Agents**

`custom_tool_use_id` and `tool_use_id` are the ID fields of two different reply events in Claude Managed Agents (beta `managed-agents-2026-04-01`). `custom_tool_use_id` belongs to `user.custom_tool_result`, which returns the output of a custom tool. `tool_use_id` belongs to `user.tool_confirmation`, which allows or denies a paused call. The confirmation keeps the name `tool_use_id` even when the paused call is a custom tool's.

```json
{"type": "user.custom_tool_result", "custom_tool_use_id": "sevt_abc123", "content": [{"type": "text", "text": "No linting errors found."}]}
```

```json
{"type": "user.tool_confirmation", "tool_use_id": "sevt_abc123", "result": "deny"}
```